**Keeping `git` working with Azure DevOps and AWS CodeCommit**

People whose Claude Desktop chats and tasks ran `git` over SSH against Azure DevOps or AWS CodeCommit were warned on 2026-12-17 that this could stop working as soon as January 4, 2027. Switching to `https://` URLs for those services was the stated fix. The same date applied to commands in chats and tasks connecting to any server that offers nothing beyond the original Diffie-Hellman (DH) or a DSA key, a kind of connection that v19.39161.1 deprecated.